A sales-training firm's capture app often joins calls ten minutes late, when the presenter's demo is already on screen. Tomás, who maintains it, wants capture to begin in that case too, instead of waiting for the next presenter to start.

The Windows screen share capture example in the Zoom plugin, part of the anthropics/knowledge-work-plugins repository, handles a share already in progress. Its share event listener starts capture when another user begins sharing. Right after registering that listener with `SetEvent()`, the example also asks whether anyone is sharing now. The helper `getSharingUserId()` returns the first user in the list of current sharers, or 0 when nobody is sharing. If the ID is not 0, `startShareCapture()` runs immediately.

```cpp
g_shareController->SetEvent(g_shareEventListener);

unsigned int sharingUser = getSharingUserId();
if (sharingUser != 0) {
    startShareCapture();
}
```